One machine hosts everything for a food truck's menu-costing tool, and its developer wants a single paste-able way to confirm that a saved database copy still loads. The tool runs on self-hosted Claude Managed Agents with Docker Compose.

The backup test is one chained command. Leave the stack running, go to its Compose directory, and run:

```bash
docker compose exec -T postgres sh -c 'psql -U "$POSTGRES_USER" -d postgres \
    -c "DROP DATABASE IF EXISTS ${POSTGRES_DB}_restored" -c "CREATE DATABASE ${POSTGRES_DB}_restored"' \
  && age -d -i cma-backup.agekey cma_server-<old-version>.dump.age \
  | docker compose exec -T postgres sh -c 'pg_restore -U "$POSTGRES_USER" -d "${POSTGRES_DB}_restored" --no-owner --exit-on-error'
```

It recreates a second database with the `_restored` suffix, decrypts the backup with `age`, and loads it there. Swap in your own paths for the backup and its backup key. Keep `$POSTGRES_USER` and `$POSTGRES_DB` exactly as written, because the container sets them. Don't start a server on the second database, since it would rerun unfinished turns.